An organization can keep Claude Science from running code in cloud environments hosted by Anthropic. Until the organization sets that option, it does not restrict Claude Science, and this unset state is what a null `previous_value` represents in the logged change. The log comes from the Claude Compliance API endpoint `GET /v1/compliance/activities`, where the `updates` array of a `ClaudeOrganizationSettingsUpdated` activity names the change `claude_science_cloud_execution_disabled`.